**Five calls in a loop, one permission behind them**

A map-tile rendering service has a loop on its own servers that asks for the next task, confirms receipt, reports that it is still alive, changes the task's record and sometimes halts it. The developer expects to look up five separate grants.

Claude Models on Google Cloud (Anthropic managed) puts all five actions of a self-hosted sandbox worker under a single IAM permission, `environments.processWork`:

```
GET  /v1/environments/{environment_id}/work/poll
POST /v1/environments/{environment_id}/work/{work_id}/ack
POST /v1/environments/{environment_id}/work/{work_id}/heartbeat
POST /v1/environments/{environment_id}/work/{work_id}
POST /v1/environments/{environment_id}/work/{work_id}/stop
```

In order, these routes poll for work, acknowledge a work item, send a heartbeat for it, update it and stop it. Among the three predefined roles, `roles/claude.user` and `roles/claude.admin` hold the permission and `roles/claude.viewer` does not. Running the session itself takes other permissions too, such as `sessions.get` and `sessions.update`.